`src/lib/internal/toolsets/errors.ts` in anthropic-sdk-typescript is where each SDK-defined toolset failure has its own subclass. The repository's REVIEW.md enforces this arrangement in code review. A new SDK-defined toolset failure is reported as Important if it is thrown as a plain `ToolError` or `ToolsetUsageError`, or if a helper function builds it instead of its own class.